A city tour kiosk fetches the forecast that Claude asked for, and its developer plans to send back only that forecast as a short follow-up. The follow-up in a Claude Messages API tool loop needs more than that.

The second request repeats everything from the first: `model`, `max_tokens`, `tools` and the original user message. It then appends an `assistant` message holding the first response's `content`, followed by a `user` message holding the tool's result. The `messages` array becomes:

```json
[
  { "role": "user", "content": "What should I pack for Lands End today?" },
  {
    "role": "assistant",
    "content": [
      { "type": "thinking", "thinking": "", "signature": "EosnCkYICxIMMb3L" },
      {
        "type": "tool_use",
        "id": "toolu_01T1x1fJ34qAmk2tNTrN7Up6",
        "name": "get_weather",
        "input": { "city": "San Francisco" }
      }
    ]
  },
  {
    "role": "user",
    "content": [
      {
        "type": "tool_result",
        "tool_use_id": "toolu_01T1x1fJ34qAmk2tNTrN7Up6",
        "content": "Morning fog, then sun. High of 64°F, wind 15 mph."
      }
    ]
  }
]
```

The kiosk sends this with the same tool definition as before.